`ant auth login`, the interactive sign-in of the `ant` CLI for the Claude API, is meant for two uses: local development and scripting on your own machine. It works through a browser-based OAuth flow against the Claude Console. Workloads that run non-interactively are outside its intended use. For CI, servers and containers, authenticate with Workload Identity Federation instead.